A fragment like `"ello frien"` makes little sense alone, because the Claude Messages API doesn't cut streamed text at word boundaries. The piece has to be applied to the right block of the message, and the event says which one. It arrives as `{"type": "text_delta", "text": "ello frien"}`, the delta form used for a `text` block, placed in the `delta` field of a `content_block_delta` event. The number naming the target `content` block sits beside it in the field called `index`.